# Allow and deny rules in the Claude Agent SDK

An agent built on the Claude Agent SDK carries two lists that settle tool calls ahead of time. One list approves calls in advance and the other blocks them. In TypeScript they are `allowedTools` and `disallowedTools`. Python spells them `allowed_tools` and `disallowed_tools`.

The allow list is not a list of the only tools Claude may use. A tool in the session that appears in neither list is still callable. When such a call needs approval, it falls through to the permission mode, the global setting (for example `default`, `acceptEdits` or `bypassPermissions`) that governs how Claude uses tools.

## Two ways to write an allow entry

A **bare name** covers a whole tool. In Python:

```python
allowed_tools=["Read", "Grep"]
```

This entry auto-approves `Read` and `Grep` calls with one exception: reads from network paths. No allow rule approves a file-reading tool's read from a network path.

Bare names approve most calls to the tool, not all of them. An entry of `Edit` leaves two notable gaps: `Edit` and `Write` calls on protected paths in a local session, and the actions that no permission mode auto-approves.

A **scoped rule** adds a pattern in parentheses:

```python
allowed_tools=["Bash(npm test *)"]
```

Only `Bash` calls that match `npm test *` are auto-approved by this rule. Any other `Bash` call that needs approval moves on to the permission mode, the same place an unlisted tool's call would go.